**Handoff ticket: federation is configured, application wiring remains**

*From:* organization admin. *To:* Python service owner.

I ran the Connect workload wizard in the Claude Console, so your service can now use Workload Identity Federation (WIF), which trades the JWT from our identity provider for a short-lived Claude API token. I recorded the two IDs the wizard produced: the federation rule (`fdrl_...`) and the service account (`svac_...`). Your workload sends both in every token exchange along with our organization ID. Our rule covers two workspaces, so the workspace ID is required as well.

*Task 1: a first call with explicit credentials.* The Anthropic Python SDK accepts them in the `credentials` argument. Substitute the real IDs:

```python
from anthropic import Anthropic, WorkloadIdentityCredentials, IdentityTokenFile

client = Anthropic(
    credentials=WorkloadIdentityCredentials(
        identity_token_provider=IdentityTokenFile(
            "/var/run/secrets/anthropic.com/token"
        ),
        federation_rule_id="fdrl_...",
        organization_id="00000000-0000-0000-0000-000000000000",
        service_account_id="svac_...",
        workspace_id="wrkspc_...",
    ),
)

message = client.messages.create(
    model="claude-opus-5-6",
    max_tokens=1024,
    messages=[{"role": "user", "content": "Hello, Claude"}],
)
```

No API key is passed anywhere.

*Task 2: move to the production pattern.* The client can also be constructed with no arguments, as `Anthropic()`. In that form the SDK looks for credentials in environment variables or the active profile, following its credential precedence order. Anthropic recommends this for production: build one container image, deploy it everywhere, and inject these variables for each environment:

- `ANTHROPIC_FEDERATION_RULE_ID`
- `ANTHROPIC_ORGANIZATION_ID`
- `ANTHROPIC_SERVICE_ACCOUNT_ID`
- `ANTHROPIC_WORKSPACE_ID`
- `ANTHROPIC_IDENTITY_TOKEN_FILE`

*Watch for:* a leftover `ANTHROPIC_API_KEY`. It ranks above the federation environment variables and silently overrides them, so unset it wherever the service runs.